When an instructor at a coding bootcamp clicks "Start lab", the platform sets up a separate agent session for each of 900 students in one go. Many setups are rejected, although the organization's Messages API usage is low.

The platform runs on Claude Managed Agents, whose endpoints are rate-limited for each organization, separately from the Messages API rate limits. Create endpoints, such as those for agents, sessions, and environments, allow 300 requests per minute. Spare Messages API capacity doesn't add to that figure.

Queue the setup work and pace it at 300 create requests per minute or fewer, which spreads 900 session creations over about three minutes. If the lab also creates agents or environments, count those calls too. Even spacing helps, because a per-minute limit can be enforced over shorter intervals.